Approvals on `useExternalStoreRuntime` and the `defineToolkit`/`Tools` API are the reason one Anthropic sample app asks for `@assistant-ui/react` at version 0.14.27 or later. Alongside that package it requires Node 22+ and version 1.0 or later of `@anthropic-ai/sdk`. The app with these minimums is the assistant-ui × Claude Managed Agents quickstart, kept under `managed-agents/assistant-ui` in anthropics/claude-quickstarts.